Server archiving of a dynamic workflow run's thread in Claude Managed Agents (beta) includes a stop step whenever the thread is still busy. Busy covers two states: running, or waiting on your client for an answer. The server halts such a thread first and archives it afterward. This applies both when the run ends and when the server archives the thread earlier. Any call the thread made that your client has not yet answered becomes void at that point.